Reading a child organization's Plugins through the Claude API takes a particular key: one with the `read:org_audit` or `read:compliance_org_data` scope, created for all of the parent's linked organizations. Other keys are confined to their own organization and get a 404 for naming another. The child is given by UUID or by `org_`-prefixed ID and replaces the key's creating organization as the target. List Plugins (`GET /v1/organizations/plugins`), available to Claude Enterprise organizations only, takes this value in the `organization_id` query parameter, which is mandatory for keys lacking an organization of their own.